# Acceptance tests for a home-built transparency log client

A team can verify the Access Transparency transparency log (beta) without `axt-verify` and without the proof endpoints. The log follows C2SP tlog-tiles, and its hash tiles (static, cacheable blocks of Merkle tree hashes) are the primary interface. The proof endpoints exist for convenience. The tests below check such a client before it goes into service.

**Test 1: key type.** The tlog-tiles library supports ECDSA note keys. With that support it can compute both inclusion and consistency proofs from tiles.

**Test 2: request wrapper.** Every request carries the `x-api-key` and `anthropic-version` headers. With a parent-organization key it also carries the `organization_id` parameter. A generic client needs a thin wrapper to add these.

**Test 3: mixed leaf versions.** The first byte of a leaf entry names the field set the leaf commits to, and one log may contain more than one version. The client passes if it rebuilds the candidate entries for an event and accepts the event when the inclusion proof matches one, with no stored version per event.

**Test 4: fresh events.** If the client also calls the inclusion proof endpoint, a `404` for a just-served event triggers a delayed retry, since the checkpoint covering that position follows shortly. An alert fires only when the proof remains unavailable a day later.

**Test 5: key rotation.** A client that pins published fingerprints is loaded with the new fingerprint and its switch date before that date. A client that stores the verifier key set locally downloads the set again upon seeing a signature with a key hash it lacks.

**Test 6: history after rotation.** The client verifies one checkpoint signed by the new key and a consistency proof from its saved checkpoint to that one. The pair covers all earlier entries, because a checkpoint commits to the whole history.